**Q: Designing the results table for an eval of three Claude API configurations. So far the columns are variant and pass rate. Missing anything?**

Add cost and latency for every variant, beside the quality score. The question behind an eval is usually some form of "what quality can I get for what cost and latency?", and pass rate alone rarely answers it. Lead with absolute numbers so that the quality-versus-cost and quality-versus-latency trade-offs are visible in the table itself. Also verify that each performance metric reflects the model under test and not the rig around it: latency should exclude client-side retries and local queueing, for instance, and an LLM judge's cost should be recorded separately.